**Q: When a tool on my MCP server blows up, can Claude look at my code or stack trace to figure out what happened?**

No. Claude can't see the code that your tool runs. When a tool on an MCP (Model Context Protocol) server fails, the server sends Claude an error message, and that message is Claude's only clue about what went wrong.

Take a meeting-room booking server with a `book_room` tool. If the call fails and the server sends back only `Error executing tool book_room`, that one line is everything Claude has to work with. The cause may be obvious to you as the author of the function, but it stays invisible to Claude unless you write it into the error message.